Elena, a QA lead, clicks approve in her browser, sees no error, and is ready to tell her team that the morning bug report is working. A clean approval proves less than she thinks.

In the Sentry triage quickstart from Anthropic's claude-quickstarts repository, the OAuth consent completes and the `mcp_oauth` credential saves to the Claude Managed Agents vault even when the Sentry organization will reject the token. SSO-enforced or otherwise policy-restricted orgs can do that on every call.

For this reason the quickstart's `oauth_setup.py` runs a probe named `mcp-oauth-validate` right after it creates the credential. The probe catches the problem when it can, which is not a guarantee. Elena should read its result, and if her org uses SSO, she should follow the quickstart's advice to treat it as possibly affected until a manual run proves otherwise.